The team behind a voice ordering line for a pizza chain wants callers to hear replies sooner. Their lead has collected speed-up ideas on a whiteboard and wants to mark which ones will raise the Claude API bill.

In Claude API latency work, a lever is a change that may shorten the wait. These levers cost extra money:

- fast mode
- pre-warming
- a longer cache duration
- keep-alives
- hedged requests
- concurrent subagents
- a larger model
- a higher effort level

The `/claude-api latency-optimize` workflow treats these as paid levers. When one is about to be measured and no cost limit has been set, it asks whether cost per task may go up. Alongside that question it shows today's cost per task and what the lever would add, taken from the lever's live documentation page. If the lead doesn't answer, the limit is no extra cost.